**Action + Understanding: the philosophy behind Anthropic Cookbooks**

The anthropics/claude-cookbooks repository on GitHub holds code and guides for developers building with Claude. It also contains a skill called cookbook-audit, a set of instructions for reviewing a cookbook notebook against a rubric. That skill names the content philosophy of the cookbooks "Action + Understanding". Cookbooks are primarily action-oriented, they incorporate understanding strategically, and they are informed by the Diataxis framework.

Seven core principles spell the philosophy out. Three of them concern the task itself. Practical focus means showing users how to accomplish specific tasks with working code. Problem-first framing means leading with the problem being solved and the value delivered, not the machinery. Builder's perspective means writing from the user's point of view and solving real problems.

Three more concern understanding. Agency-building helps users see why an approach works, not just how. Transferable knowledge means teaching patterns and principles that apply beyond the specific example. Critical thinking encourages users to question outputs, recognize limitations and make informed choices. The seventh principle, learning contracts, asks that a notebook state its learning objectives upfront and map back to them in its conclusion.

The skill's description of a good cookbook follows from these principles. Such a cookbook helps users solve today's problem, and it also helps them understand the principles underlying the solution, so that they recognize when and how to adapt an approach. According to the skill, users will then be able to make more informed decisions about AI system design, develop judgement about model outputs, and build skills that transfer to future AI systems.